**Q: New to this. Claude Code refused a Bash command and said the sandbox is off for the session. What does that mean?**

It means the sandbox, which Claude Code uses to run sandboxed Bash commands, couldn't start. Claude Code 2.1.328 (November 19, 2026) changed how that failure is reported: the next sandboxed Bash command is refused, and the refusal says that the sandbox is off for the session.

That refused command is how you find out about the problem, so read its message as describing the whole session, not only that one command. One exception applies: this way of reporting is used unless the `sandbox.failIfUnavailable` setting is set.